**Q: My Datadog log search body starts with a top-level `filter`. I can send that same flat body to search APM spans, can't I?**

No. Log search uses the flat shape, but `POST /api/v2/spans/events/search` expects its body inside a JSON:API envelope, meaning a `data` object that holds a `type` and the `attributes`. The datadog-api skill in Anthropic's claude-tag-plugins repository shows it this way:

```
{"data":{"type":"search_request","attributes":{"filter":{"query","from","to"},"sort","page":{"limit","cursor"}}}}
```

Aggregating spans with `POST /api/v2/spans/analytics/aggregate` uses the same envelope, and there `attributes.compute` and `attributes.group_by` work like log aggregation. When a call returns `400`, check whether the envelope is missing or included where it doesn't belong.